A small studio tags user-uploaded song titles by genre with Claude Haiku 4.5. Its code fixes a reasoning allowance, tunes randomness, and starts the model's reply with an opening brace to coax out JSON. Moving to Claude Haiku 5.5 turns those calls into 400 errors from the Claude API.

Each of the three habits is rejected by Claude Haiku 5.5, and each has a fix:

- **`budget_tokens`:** replace it with `thinking: {type: "adaptive"}` and set depth through `output_config.effort`.
- **Non-default sampling parameters:** remove them.
- **Assistant prefill**, meaning a final `assistant` message that begins the reply: end `messages` with a user turn, and use structured outputs to get the JSON.

Any one of the three is enough to cause the 400, so the studio has to clear all of them from the code carried over from Haiku 4.5.